An access token with the `org:admin` scope authenticates each Admin API request that sets up customer-owned storage on Amazon S3, the Enterprise Frontier Safeguards (EFS, beta) feature for Sealed Safety Data. The scope alone is not the whole requirement, because the account behind the token must also have the admin role. These tokens are short-lived. Get a new token whenever a request returns a 401 error.